Two notes from the same morning sit in front of a quality coordinator at a primary care clinic. One mentions the patient's smoking status in passing in the history. The other has a health-maintenance section where a measure was recorded on purpose. Which one supports a tracking code on the claim?

Under the procedure-coding skill in Anthropic's anthropics/healthcare repository, only the second does. The skill tells Claude to output a CPT Category II code (four digits plus F, written ####F) only when the note shows the measure was deliberately captured for reporting. It names three forms of evidence:

- a quality-measure or health-maintenance section
- measure-specific attestation language
- a structured screening result

These codes are reported when an encounter is part of a quality-reporting workflow, so a passing mention in routine vitals or history is not enough. The first note gets no ####F code.